**Prefixing names to remember which run made what**

A podcast-analytics startup runs a Managed Agents session per show. To find one session's files later, the developer prefixes every file name with a run code, lists all files and searches for the prefix.

Claude Platform's Files API has a parameter for this. `scope_id` limits a file list to the files of one session. It works under a Managed Agents beta header, so it is a Files feature in beta and is reached through the SDK's beta namespace, not the stable one.

In the TypeScript SDK, the developer makes the list call on `client.beta.files` instead of `client.files`, passes the Managed Agents beta in `betas`, and sets `scope_id`. A C# service would use `client.Beta.Files` with `Betas`. The narrower list is a filter only: files remain accessible to any API key with access to the workspace.